**Sending Agent SDK traffic through a company gateway (commerce-agents)**

An organization that runs its own gateway in front of Claude can route the shopping and merchant agents from Anthropic's commerce-agents repository through it on the Agent SDK path. The agents keep first-party model ids, present `ANTHROPIC_API_KEY` or `ANTHROPIC_AUTH_TOKEN` as the credential, and may optionally use `ANTHROPIC_CUSTOM_HEADERS`. The gateway's address is the single required setting, and it goes in `ANTHROPIC_BASE_URL`.

```python
from merchant_agent_sdk import make_options

options, toolset = make_options()
options.env.update({"ANTHROPIC_BASE_URL": "https://llm-gateway.internal.example"})
```